To pass a sound clip to an LLM, or to carry one that comes from it, under version 2026-07-28 of the Model Context Protocol (MCP) schema, encode the audio as base64, put that string in `data`, state its MIME type in `mimeType`, and set `type` to `"audio"`. An object with those three mandatory fields is an `AudioContent` block. It can also hold the optional `annotations` and `_meta` fields. A WAV example:

```json
{
  "type": "audio",
  "data": "UklGRiQAAABXQVZFZm10IBAAAAABAAEARKwAAIhYAQACABAAZGF0YQAAAAA=",
  "mimeType": "audio/wav"
}
```